**Q: I want people to sign in to Claude Desktop on 3P less often on Amazon Bedrock. If I raise Session duration on the permission set, does that cut down the prompts?**

A: It doesn't. The **Session duration** on the IAM Identity Center permission set determines how long each set of temporary AWS credentials lasts before the app requests a new set from IAM Identity Center. Set it to between 8 and 12 hours.

How often users sign in follows a different setting, the access portal session duration, so that is the one that governs sign-in frequency. The permission set itself applies to the named-profile and in-app AWS sign-in approaches; the bearer-token and identity provider sign-in approaches don't create one.